Two numbers bound how much text a developer can handle with one of Anthropic's models: 1M tokens of context and 128K tokens of output at most. These are the limits of Claude Opus 5. No larger context size exists above the standard one for this model, because Anthropic lists the 1M token window as the default and also as the maximum.